**Q: I'm writing my first MCP client. What do I send to ask a server for suggestions on a half-typed argument?**

Send a `completion/complete` request. In the Model Context Protocol (MCP) 2026-07-28 specification, its params carry `ref`, which says what is being completed, and `argument`, an object with the argument's `name` and its current `value`. This request asks for suggestions for `language` on the `code_review` prompt after the user typed "py":

```json
{
  "jsonrpc": "2.0",
  "id": 1,
  "method": "completion/complete",
  "params": {
    "ref": {
      "type": "ref/prompt",
      "name": "code_review"
    },
    "argument": {
      "name": "language",
      "value": "py"
    }
  }
}
```

The example is shortened: it omits the `_meta` request metadata, and a real request MUST include the required `_meta` fields.